**I'm new to operating self-hosted Claude Managed Agents. For a rollback, which hostnames have to come out of the old release's config?**

If you use workload authorization grants (WAG), the beta feature that gets each agent an OAuth access token, two kinds of host must stay out: the host of each `wag` credential, and the host of each authorization server. Keep them out of the old release's `mcp` lists and out of `CMA_MCP__ALLOWED_HOSTNAMES`.

A server may then be unable to start because another setting still lists those hosts. In that case, remove them from that setting too, along with any entry that ends up empty. On a release with grants, the hosts go back only after the remaining recovery steps are done.